A contracts administrator who helps maintain a Claude for Legal plugin notices that a renewal's last day to cancel falls on a Sunday. The date reached her calendar correctly only after she asked which weekday it was, and she doubts every user would think to ask. The contributing guide in Anthropic's anthropics/claude-for-legal repository gives this situation as an example of behavior that belongs in the skill. A cancel-by date on a Sunday should not land on the calendar correctly only because the user thought to ask about weekdays. The fix it prescribes is a business-day roll-back, meaning the date is moved back to a business day, and it names two places that should carry the roll-back themselves: the register schema and the Mode 2 output. Her change builds it into both, so that it applies without the follow-up question.